Acknowledge first, process second: that is the order required of a server receiving Zoom webhooks for Realtime Media Streams (RTMS), according to the RTMS quickstart in the Zoom plugin for Claude. An HTTP 200 reply has to go out right away, ahead of any handling of the event, and the quickstart's code comment labels the rule "CRITICAL". Its Express example follows the rule by opening the `/webhook` route, before any work such as `RTMSManager.handleEvent(event, payload)`, with this line:

```javascript
res.status(200).send();  // FIRST!
```